**On AWS I pass my workspace in a header when I archive a Managed Agents thread. How does Google Cloud know my project and workspace, and what credential does it take?**

The Google Cloud (Anthropic managed) example for Archive Session Thread (beta) puts both values in the URL path on `claude.googleapis.com`:

```
/v1/projects/{project}/locations/global/workspaces/{workspace_id}/invoke/...
```

After `invoke` comes the ordinary endpoint path, `/v1/sessions/{session_id}/threads/{thread_id}/archive`. The location segment in the example is `global`, and the request sends no `anthropic-workspace-id` header, unlike the Claude Platform on AWS example.

For credentials, it uses a bearer token printed by `gcloud`:

```bash
-H "Authorization: Bearer $(gcloud auth application-default print-access-token)"
```